**Q: My MCP server looks up the user from the API key Claude sends. Two coworkers on a Team plan show up as the same person. What went wrong?**

A: The key can't tell them apart. On Claude Team and Enterprise plans, an Owner adds the custom connector and enters the static credential for everyone, so every member's requests arrive with an identical key. A remote MCP server therefore shouldn't treat a static credential as a user's identity. If your tools need to act as the individual user, switch to OAuth 2.0, where each person signs in to your service with their own account when they connect.